# Mods and plugins in Claude Code 2.1.288 to 2.1.290

Claude Code 2.1.287 introduced Claude Mods, described in the changelog with the line "plugins may now modify deeper behavior". The three releases that followed extended what a mod can read, clarified how agents are identified, and added a way to manage marketplaces from VS Code.

The first extension concerned the screen. Release 2.1.288 gave mods this function:

```
$.ui.selection()
```

It returns the text that the user last selected in fullscreen mode. When the selection lies within one transcript row, it returns that row as well.

Agent identity came next. Release 2.1.289 added `agent.spawn` for teammates and introduced one agent id across plugin hook events. It also added idle and waiting states to the results of this call:

```
$.agent.list()
```

Release 2.1.290 continued that work in Agent results. For an in-process teammate, `agent_id` was changed to carry the agent ID. The address in the form `name@team` was not removed, and it stays in `teammate_id`. The same change narrowed TeammateIdle hooks, which stopped firing from a teammate's subagents or forks. An author whose code read the address from `agent_id` should read it from `teammate_id`.

On the user's side, the 2.1.290 VS Code extension added a way to review and run a plugin marketplace's install or update command from the Manage plugins dialog. That release also made the extension show message timestamps by default, which the Claude Code: Show Message Timestamps setting turns off.